**Harmless coding tutor: is a refusal branch dead code?**

*My app teaches C programming and sends plain Messages API streaming requests. No safety settings anywhere. Can I delete the refusal branch?*

Keep it. Streaming refusals are always on in the Messages API. Safety classifiers check a response while it streams and can stop it for a possible policy violation, so any stream can finish with `stop_reason` `"refusal"`. The stream closes normally, with no error event, and the stop reason comes only at the end. With the Python SDK, test it on the final message:

```python
with client.messages.stream(
    model="claude-opus-5-6",
    max_tokens=1024,
    messages=messages,
) as stream:
    for text in stream.text_stream:
        print(text, end="", flush=True)
    response = stream.get_final_message()

if response.stop_reason == "refusal":
    messages.pop()
```

The `messages.pop()` call removes the declined turn, which would otherwise keep drawing refusals from the same model.